Tomás keeps a text file of long prompts and pastes the same one into Claude Code several times a day to prepare release notes. His teammates each have their own slightly different copy.

The Claude Code team's rule of thumb applies here: anything done more than once a day should become a skill. A skill is a reusable workflow written in a `SKILL.md` file inside its own named folder:

```
.claude/skills/<name>/SKILL.md
```

Tomás moves his prompt into that file, picks a name for the folder and checks it into the repository, which shares one version with the whole team.

A colleague mentions that an older project stores similar workflows under `.claude/commands/`. That legacy path still works in Claude Code, so those files keep functioning. Skills are the recommended approach, though, which makes `.claude/skills/` the right home for Tomás's new workflow.